Deprecated on one Sonnet model and gone on the next: that was the path of the fixed thinking budget on the Claude API. A developer on Claude Sonnet 4.6 met a deprecation for `thinking: {type: "enabled", budget_tokens: N}`, the manual extended thinking setting. On Claude Sonnet 5, released June 30, 2026, the setting no longer existed and sending it produced a 400 error. The thinking mode that Claude Sonnet 5 had on by default was adaptive thinking.